Claude Sonnet 5 System Card is the title of the document at https://www.anthropic.com/claude-sonnet-5-system-card, which gives detailed documentation of Claude Sonnet 5. It is distinct from the Claude Opus 5 System Card, which does the same job for Claude Opus 5 and is found at https://www.anthropic.com/claude-opus-5-system-card. The two addresses differ only in the family name, `sonnet` or `opus`.